Claude Fable models, meaning Fable 5.2, Fable 5.1, and Fable 5, are billed at standard API rates in two settings: usage-based Enterprise plans and the Claude API. Both follow the same rule, so an organization on a usage-based Enterprise plan and a developer calling the Claude API each pay those rates for Fable access. Anthropic's API pricing page lists the current price for each model.